**Q: A user of my chat interface sends a follow-up, it waits in the queue, and then they change their mind. Can I pull that message back before the agent acts on it? This is with the Claude Agent SDK for TypeScript.**

Yes, provided the message is still waiting. Version 0.2.76 of the Claude Agent SDK for TypeScript added the `cancel_async_message` control subtype, which drops a queued user message before execution. The message to drop is identified by its UUID, so your interface needs to know the UUID of the queued message it wants to withdraw. The control subtype targets messages that are queued and have not yet executed.